**Q: I only have one bank connected in Claude's Personal Finance. If I remove it and add it back next week, my budget widgets will still be there, right?**

They won't. Unlinking your last linked bank resets the dashboard: your widgets, their settings (such as budgets), and your setup answers are deleted, and this can't be undone.

If you still want to unlink, open Personal Finance (a US-only beta on Pro, Max, and Ultra plans) and go to your linked accounts. That's the three-dot menu ("...") and then "Manage linked accounts" on the web and Claude Desktop, or the gear icon on iOS and Android. Select "Unlink" on the bank (on iOS and Android, tap the bank first to open it), then select "Unlink" again to confirm.